**Why Claude Code checks some file reads separately**

Merely looking up certain file paths can open contact with another machine, and on Windows your credentials can be sent to that machine in the process. Claude Code therefore applies a dedicated permission check whenever a file-reading tool such as Read, Grep, or Glob reads from one of these locations. Examples are `/net/fileserver/notes.txt`, a `/net` automount path on macOS and Linux, and `\\server\share\file`, a UNC path on Windows. Claude Code calls these network paths.